Seeing `"requested"` in a capability grant entry of the Claude Compliance API feed (`GET /v1/compliance/activities`) shows that an admin asked for the grant, not that it is in effect, since that status is reported separately. The same `action` field reads `"removed"` when the grant was taken off the role-based access control (RBAC) custom role, and `"unspecified"` is also a possible value. Each entry includes `role_id` and names the kind of grant in `grant_type`. The activity type is `rbac_role_grant_updated`.